Tomás writes a study helper for geography students. His code builds each Claude API message the way people talk: the student's question first, then the map being asked about. He wonders whether the order makes any difference.

It does. In a Claude API message, `content` can be a list of content blocks, and the image or PDF block should come before the text block, because Claude tends to give better answers when the file is first. Tomás swaps the two entries in his Python list, where `map_url` is a public https:// address:

```python
content = [
    {"type": "image", "source": {"type": "url", "url": map_url}},
    {"type": "text", "text": "Which river crosses this region?"},
]
```

The same ordering applies when a student attaches a PDF worksheet: the document block, with `type` set to `"document"`, goes ahead of the question.